**We've been served with a subpoena. How does the Litigation Counsel Plugin deal with that, and what do I get back?**

Subpoenas served on the company have their own command in the litigation-legal plugin (the Litigation Counsel Plugin in Anthropic's anthropics/claude-for-legal repository):

```
/litigation-legal:subpoena-triage [path]
```

Two outputs come from it. The first is a `triage.md`, the plugin's analysis file for an inbound item, which covers scope, merit, options and a recommendation. The second is an objections memo. That second output differs from the received-demand command, `/litigation-legal:demand-received [path]`, which pairs its triage with an optional response draft. Both subpoena outputs are drafts for attorney review rather than legal conclusions.